`oauth_scope: org:admin` is the setting on a Workload Identity Federation (WIF) rule that gives a CI job or other automated workload admin access to the WIF endpoints of the Claude Admin API. A rule with this scope must target a service account whose `organization_role` is `admin`. It also has to be created by a person in the Claude Console, because granting a workload organization-admin access is a deliberate human action that automation cannot bootstrap for itself. Each organization needs this setup once.